**The `Invalid input` error on a plugin source in Claude Code**

`plugins.i.source: Invalid input` is an error-level message that `claude plugin validate` prints when it checks a Claude Code `marketplace.json`, the file that defines a plugin marketplace. Here `i` stands for the index of the entry in the `plugins` list. The message means that the entry's `source`, the object telling Claude Code where to fetch that plugin, matched none of the known source types. Because the text doesn't name a particular field, the maintainer has to inspect the whole `source` object to find the mismatch.